**How to get a Zoom Video SDK React Native project building on Android**

These steps collect the build advice from the React Native troubleshooting guide in the video-sdk skill of the Zoom plugin, found in the anthropics/knowledge-work-plugins repository. Each step applies only when its symptom appears.

1. **The React Native CLI does not detect the Android SDK or adb.** Add the file `android/local.properties` and give it a valid `sdk.dir`. Then check the environment of the shell that runs `react-native run-android`: `ANDROID_HOME`, `ANDROID_SDK_ROOT` and PATH, including `platform-tools`, need to be set in that shell.

2. **CMake or Gradle fails in native modules on Windows.** Repeated `build.ninja` dirty/regeneration failures are the guide's example of this symptom, which it lists for projects in deep paths. Move the project to a short path such as `C:\temp\rn-video-sdk-example`, clean the Android artifacts, and rebuild from the shorter location.

3. **Metro, the React Native bundler, cannot resolve `@zoom/react-native-videosdk`.** Pin and install a published version of the package. The guide's example is:

```
@zoom/react-native-videosdk@2.4.5
```

   After installing it, reinstall node modules and restart Metro.

4. **Other platform build or runtime issues remain.** Verify that the React Native version and the package version are compatible. Reinstall pods and Gradle dependencies after package changes, which is relevant if step 3 changed the installed package. Finally, validate the native bridge files and the linked binaries.